**A nested AGENTS.md after compaction or a mid-session edit**

After a compaction in Claude Code, a subdirectory's `AGENTS.md` is not among the recently read files that the engine restores; it comes back only when the next `Read` under that directory attaches it again. An edit to that file during the session likewise goes without a new announcement. The cause of both is that the nested file never enters the loop's read-file state, because it was attached by a plugin: agents-md, the mod that loads `AGENTS.md` in its `claude-md-or-agents-md` (default) and `claude-md-and-agents-md` modes.